Cost Breakdown (`COST_BREAKDOWN_RAW_TRANSACTIONS`) is a TRES Finance report that the tres-report-analyzer playbook, in the TRES Finance plugin for Claude Code, treats as an extension of the Transaction Ledger analysis. Claude runs every Transaction Ledger check and then four more on the raw_data tab. It counts disposal transactions with lot detail, verifies that lot ordering matches the declared method (under FIFO the oldest lots are consumed first), finds disposals with missing lot data, and counts cross-wallet lot consumption, meaning disposals that used lots acquired in a different wallet.